**Two alerts added to the Claude Code VS Code extension**

VS Code users got two new alerts in Claude Code 2.1.354, released December 21, 2026. One warns that prompt caching is off and can be dismissed; it appears when the cause is `DISABLE_PROMPT_CACHING` or a per-model variable like `DISABLE_PROMPT_CACHING_OPUS`. The other reaches you through a system notification when you are working in a different window and Claude needs you. That one is optional, belongs to the extension's new look, and is enabled with `claudeCode.systemNotifications`.